# Review Comments on a Team Runbook for /ship

A teammate drafted this runbook for Claude Code's `/ship` command, which opens a pull request or merge request and starts a watch, Claude's ongoing work on the request:

```
1. GitHub Enterprise failure: run gh auth login.
2. "sandbox would stop the watch": just run /ship again.
3. "may land merge request": commit and push whenever you like.
```

**Line 1.** Two different messages need two different fixes. When `/ship` opens no pull request and prints `doesn't show a sign-in there`, the GitHub Enterprise command needs the host: `gh auth login --hostname HOST`. When it prints `can't tell that the remote`, the user should push the branch and open the pull request themselves.

**Line 2.** Please add the scope. `Claude Code's sandbox would stop the watch` appeared on GitLab, Bitbucket, or Azure DevOps in versions before v2.1.352, for example with the sandbox on and the session not in auto mode. A user outside auto mode should switch to it before rerunning `/ship`. A user already in auto mode should push the branch and track its checks and comments on the host.

**Line 3.** Order matters here. `may land merge request` and `may land pull request` mean that the request is already open and the host may merge it without anyone acting, as with auto-merge on. To keep it from merging without the newer work, stop the automatic merge first:

| Host | Action |
| :- | :- |
| GitLab | Turn off auto-merge |
| Azure DevOps | Cancel auto-complete |
| bitbucket.org | Remove the pull request from the merge queue |

After that, commit the work and run `git push <remote> <branch>` in the shell.